To begin a Claude Slides presentation from the sidebar instead of from a chat you already have going, there's a dedicated entry point. It opens a conversation where you then describe the slides you want Claude to build. You reach it by opening Artifacts in the sidebar and starting a deck under the heading Make something new.